The `agent` field in the example deployment run from the Claude API's beta Run Deployment Now endpoint is an object rather than a plain string. It holds the agent's `id`, a `type` set to `"agent"` and a numeric `version`:

```json
"agent": {
  "id": "agent_011CZkYqphY8vELVzwCUpqiQ",
  "type": "agent",
  "version": 1
}
```

The identifier and the version number shown here are sample values.